How does code know whether a schema-constrained response from the Claude API can be trusted? It depends on why generation ended. A response that hit the token limit (`max_tokens`), was declined (`refusal`) or ended for any other unexpected reason may break the schema. Exactly one value clears each kind of structured output: JSON output needs `end_turn`, while reading a strict tool's input and executing tools needs `tool_use`. The response field that carries this value is `stop_reason`.